For some users, the terminal stayed a slightly intimidating place, which Anthropic described as a literal "black box." That was a barrier to the agentic capabilities offered by Claude Code. Anthropic's response was to bring those capabilities into the same chat interface in which people already talked to Claude, and the product it built for this purpose is Claude Cowork.